Anthropic support is the channel through which data access gets enabled in Claude for Education. Primary Owner Data Exports, the Audit Log and Thumbs Feedback start out disabled for this product. Anthropic recognizes that universities may have legitimate needs to access data, and in those situations the Primary Owner, the role designated to manage the university's accounts, must reach out to support to request and enable access.